**Q: I'm reading up on MCP sampling with tools. What did that proposal leave for later?**

SEP-1577, "Sampling With Tools," is a Model Context Protocol Standards Track proposal created 2025-09-30 and now Final. It added `tools` and `toolChoice` to `sampling/createMessage`, the method an MCP server uses to request a model completion through the client. It also listed possible follow-ups that were out of scope but that its design took care not to preclude:

- streaming support
- cache friendliness updates
- letting the client run an agentic loop over server tools, either the requesting server's or other servers'
- letting clients expose tools that servers can list and call
- simpler structured outputs

None of these were part of SEP-1577. The SEP is a historical record of the accepted design, so the current MCP specification is authoritative for requirements.